A crossword publisher's agent checks clue files against an in-house word list. Its system prompt ends with a plea not to look anything up online, and the developer would prefer a setting over a request.

The agent is defined with the Anthropic Terraform provider (beta), where individual tools of the Claude Managed Agents toolset can be switched off. A `configs` list goes inside `agent_toolset_20260401`, and each entry is keyed by the tool's name:

```hcl
resource "anthropic_beta_agent" "clues" {
  name  = "Clue Checker"
  model = { id = "claude-opus-5-6" }
  tools = [{
    agent_toolset_20260401 = {
      configs = [
        { web_fetch = { enabled = false } },
        { web_search = { enabled = false } },
      ]
    }
  }]
}
```

`web_fetch` and `web_search` each get their own entry with `enabled = false`. These arguments should come from the resource's Terraform Registry page, since API request bodies can be shaped differently.